**The prompt deployment step in Anthropic's support agent guide**

Prompt deployment, in Anthropic's customer support agent guide for Claude, means building a small application from three ingredients: the prompt, the Anthropic SDK and Streamlit, a Python framework that provides the user interface. The step exists because how well a prompt works is hard to know until it has been deployed in a test production setting and evaluations have been run on it. The finished test app starts with one command:

```bash
streamlit run app.py
```